Large system prompts could make a launch fail when they were passed as command-line text, and Claude Code 2.1.281 removed that failure by delivering them as private files. One consequence is a required migration. Any wrapper or `command` hook that adds `--system-prompt` or `--append-system-prompt` must use these flags instead:

```text
--system-prompt-file
--append-system-prompt-file
```

The component affected by this file-based delivery is the self-hosted runner, which launches Claude Code.